**Q: If the dispatch code has no state check for a message, the Claude Security plugin's Early Reachability Audit concludes that the message is allowed in any state, doesn't it?**

A: No. The required ordering for a message type, meaning the earliest state in which the protocol permits processing it, is never derived from the dispatch guards under test. The stated reason is that "a missing guard must not erase the requirement it fails to enforce". The audit, stage 2 of the plugin's attack-surface-analysis skill, records each requirement with the spec section it comes from, or with the declared intent it was reconstructed from, such as state enums, assertions or comments. Only where no written definition exists and the code declares no intent is the message type recorded as unconstrained.